Kofi administers cloud accounts for a media company. He wants to stop any one developer or department from running up an oversized AI bill, and he wants to decide in one place which models people may use.

The webinar "How to control costs and show ROI for Claude Code on Google Cloud" covers best practices for controlling AI costs, and two of the practices it names match Kofi's needs. The first is spend caps, meaning limits on spending, which the webinar discusses at three levels: by user, by team and by organization. The second is model access rules that are enforced centrally. In the same technical webinar, the presenters configure the Claude apps gateway on Google Cloud to govern spend and access. Kofi can watch it on demand on claude.com.